**Q: Max data points per chart in `/build-dashboard`?**

The limit depends on the chart type. Anthropic's build-dashboard skill, which belongs to the data plugin in the knowledge-work-plugins repository and produces self-contained HTML dashboards, gives three limits in its chart performance guidelines:

- A line chart should stay under 500 data points per series, and the data should be downsampled if needed to get there.
- A bar chart should have fewer than 50 categories.
- A scatter plot is capped at 1,000 points, with sampling used for larger datasets.

The line chart figure applies to each series separately, not to the chart as a whole.